Restricting outbound network access does not stop Claude from searching the web, fetching pages or using MCPs such as Claude in Chrome during an agentic task. Those tools fall outside network egress permissions, although Claude Cowork otherwise honors those permissions. Fetching has a boundary of its own: the web fetch tool operates on the server side and reaches only search results and URLs the user has provided. The gap matters because Cowork's internet access and agentic nature give it unique risks.